**Q: I ran a prompt from the Claude Code Migration Kit that says "no fan-out until I sign off." My understanding is that Claude is meant to quit there rather than carry on, even if the results look fine. Is that correct?**

Yes. The CLAUDE.md of Anthropic's Claude Code Migration Kit says that sign-off gates end the workflow. When a prompt says "stop and show me" or "no fan-out until I sign off," the phase is over, and Claude is told to return the evidence and exit. It must not proceed on inferred approval. You, the human, re-invoke the next phase. Resuming is free because the kit's work queues live on disk, where a unit counts as done once its output file exists at the expected path.